# Available Versus Connected: Integration Checks in the litigation-legal Plugin

The litigation-legal plugin, kept in Anthropic's GitHub repository anthropics/claude-for-legal, is set up through a skill called `/cold-start-interview`. One early step, "What's connected?", surveys the outside systems that the plugin can reach through MCP (Model Context Protocol) connectors:

- a document management system, or DMS (iManage)
- document storage (Google Drive, SharePoint, Box)
- Gmail and scheduled-tasks
- contract lifecycle management, or CLM (Ironclad)
- eDiscovery (Everlaw, Relativity, DISCO, Aurora)
- legal research (CourtListener, Descrybe, Trellis)
- outside-counsel recommendations (TopCounsel)

A user doesn't need all of them, since core features work with file access alone.

The step rests on one distinction. A connector that appears in `.mcp.json` is merely *available*, while one that is actually responding is *connected*. The skill tells Claude to check what is connected rather than what is configured, and warns that confusing the two destroys trust.

Three marks put the distinction into the report. The ✓ mark means connected (tested) and is allowed only after a simple MCP tool call, such as a list or a search, returns successfully; configuration alone never earns it. The ⚪ mark means configured but not verified, is used when the connection can't be probed, and comes with a one-line how-to. The ✗ mark means not found, and its entry names the manual fallback and how to connect.

A connector that isn't connected should also come with directions. In the skill's Box example, a Claude Cowork user goes to Settings → Connectors → Add → Box → sign in, and a Claude Code user adds the Box MCP to the config or uses `/mcp`. Without Box the plugin still works, with the user pasting documents instead of having them pulled automatically.